# Worked example: which default model does each member get?

A Claude Enterprise organization has set its organization default model to Claude Sonnet 4.6 in Organization settings > Models. It also has two groups, each with a custom role that sets its own default model:

- The Support group's role defaults to Claude Sonnet 4.6.
- The Research group's role defaults to Claude Opus 4.7, has an effort cap for that model (the highest effort level its members can select), and has its own default effort level.

The model router (beta) is off, so Auto doesn't replace these defaults.

**Priya has the Custom role and belongs to both groups.** Her roles disagree, so the most capable model becomes her default. Capability is judged first by model family (Haiku, Sonnet, Opus), and the more capable family wins, so she gets Claude Opus 4.7. Had both roles chosen models from one family, release date would decide and the newer model would win.

**Priya's effort level is bounded.** The Research role's default effort level applies to new conversations on that role's default model, and it can't exceed the organization's effort cap for Claude Opus 4.7. The role's own cap for the model still applies too, and that cap can't be set above the organization's cap for the same model.

**Tomas is an Admin who is also in the Research group.** Custom roles affect only members whose role is set to "Custom." Members with the User, Admin, or Owner role take their default model from the organization setting, so Tomas gets Claude Sonnet 4.6.